A staff member who handles feedback in one of Prosper Global's country offices, a role the organization calls a focal point, hears about Claude and asks whether it is ready for her live cases. At the time of the Claude case study, it was not. Nayid Orozco, AI Solutions and Delivery Manager, said of CARM, the Community Accountability Reporting Mechanism, "We are still in a testing phase here, not a fully integrated production system." Results were being checked case by case before any live use. The team was working toward a shared Claude Project holding CARM grading guidance and standard prompts, so that a focal point in any country could get consistent translation, theme tagging, and a suggested grade without building the setup. Prosper Global planned to connect this to Zendesk, its CARM feedback management system.